Getting the non-beta Skills API response shapes from a Claude SDK's beta namespace depends on the installed version. The threshold is 12.44.0 for C#, 1.67.0 for Ruby, 0.45.0 for PHP, 2.59.0 for Java, 1.68.0 for Go, 0.122.0 for TypeScript, and 1.2.0 for Python. From those releases on, the `skills-2025-10-02` header is no longer attached, so the shapes that `client.skills` returns also come back from `client.beta.skills`.